Sofia set up Claude Code to ask her before pushing, and it worked for weeks. Then, while working in a nested directory, Claude pushed with `git -C <dir> push` and no prompt appeared. She runs in auto mode, where a classifier replaces routine permission prompts, and her settings contain:

```json
{
  "permissions": {
    "ask": [
      "Bash(git push *)",
      "Bash(gh pr create *)"
    ]
  }
}
```

The gap comes from how these ask rules match. They cover only commands that begin with `git push` or `gh pr create`. A push written another way, such as `git -C <dir> push` or `git -c <key>=<value> push`, doesn't match the rule, so it isn't checkpointed. For a checkpoint that inspects the full command text, Sofia should add a PreToolUse hook in Claude Code.